**Wrong answers that cost more than the model**

A materials company is developing a tool that checks its chemists' calculations and explains any discrepancies. A missed error wastes a week of bench work, far more than the API bill would come to.

This is a case for the capability-first approach to choosing a Claude model: begin with a highly capable model, implementing with Claude Opus 5.6, and optimize for efficiency afterward. The approach is best for:

- complex reasoning tasks
- scientific or mathematical applications
- tasks requiring nuanced understanding
- applications where accuracy outweighs cost considerations
- advanced coding and high-autonomy agentic work

The calculation checker is scientific and mathematical, and accuracy outweighs cost for this team. They build on Claude Opus 5.6, evaluate whether it meets their requirements, and look for savings later by trying a more efficient model.